**Where detailed skill documentation belongs**

Long or detailed documentation for a Claude skill should go in the skill's `references/` folder, with a link to it from the main file. That leaves SKILL.md, the main file, holding only the core instructions. Anthropic lists this division among the best practices for instructions in "The Complete Guide to Building Skills for Claude", under the name "Use progressive disclosure".